**A script that will not pick up again**

If paused code fails to continue after you return a result, check whether the follow-up request trimmed its tool list. In programmatic tool calling on the Claude API, where Claude calls your tools from code using code execution version `code_execution_20260120` or later, resuming depends on this entry still being present:

```json
{ "type": "code_execution_20260120", "name": "code_execution" }
```

The way to keep it is to send exactly what the first request sent: that entry plus each custom tool with its `allowed_callers` value. In other words, reuse the original `tools` array.